**I set `anthropic-user-profile-id` on my Amazon Bedrock requests and saw no errors. So attribution to my end customers is working?**

If the header is the only place you send the ID, it isn't working. Amazon Bedrock doesn't read the `anthropic-user-profile-id` header, so those requests go unattributed, and you can't depend on an error to warn you.

Put the user profile ID in a top-level field of the request body:

```json
{"user_profile_id": "uprof_011CZkZCu8hGbp5mYRQgUmz9"}
```

That snippet shows only the field to add to your body. `Converse` differs, taking it inside `additionalModelRequestFields`. Check your client as well. The SDK client for the Claude API puts the ID in the header, so don't use it with Bedrock. The latest SDK client for `bedrock-mantle` writes the body field for you.